Thinking block clearing (`clear_thinking_20251015`) is the beta context editing strategy on the Claude API that manages thinking blocks from earlier assistant turns. Its effect on prompt caching depends on what it does with those blocks. Kept blocks preserve the cache, which allows cache hits and lowers input token costs. Cleared blocks invalidate the cache at the point where the clearing happens. The `keep` parameter should reflect which matters more: cache performance or available context window.